It is late, and Hélène, the on-call engineer for a news app, needs to bring back a Claude API key that someone disabled by mistake. She has only a terminal open and no wish to write a program for a one-off fix.

A single curl command against the Claude API's Enable API Key endpoint does the job. It is a POST with an empty body, hence the `Content-Length: 0` header:

```bash
curl https://api.anthropic.com/v1/organizations/api_keys/$API_KEY_ID/enable \
    -X POST \
    -H 'Content-Length: 0' \
    -H 'anthropic-version: 2026-10-21' \
    -H "Authorization: Bearer $ANTHROPIC_API_KEY"
```

`$API_KEY_ID` holds the ID of the key to turn back on, and `$ANTHROPIC_API_KEY` is the credential sent in the `Authorization` header. On success the key's `status` becomes `active`. The command won't revive an archived or expired key, and a disabled Admin API key must be re-enabled in the Console.